# Worked Example: Tuning a Claude Code 2.1.18 Terminal Session

A developer running Claude Code 2.1.18 wants to type less and keep useful information on screen. Every feature below shipped in that version or earlier.

She begins with a shell command that she has run before. She enters bash mode with `!`, types the first part of the command and presses Tab. Claude Code completes it from her bash command history, using the history-based autocomplete added in 2.1.14.

Next she runs `/keybindings`, the entry point for the customizable keyboard shortcuts added in 2.1.18. The feature lets her configure keybindings per context and create chord sequences.

Messages such as "Cooked for 1m 6s" distract her. These are turn duration messages, and 2.1.7 added the `showTurnDuration` setting to hide them. That release also let her provide feedback when accepting a permission prompt, so she adds a comment the next time she approves one.

For her status line she uses two input fields from 2.1.6, `context_window.used_percentage` and `context_window.remaining_percentage`. They were added to make context window display easier.

She finishes with three commands that 2.1.6 extended:

- In `/config`, she uses search to filter the settings quickly.
- In `/stats`, she presses `r` to cycle between Last 7 days, Last 30 days and All time.
- In `/doctor`, she reads the Updates section, which shows the auto-update channel and the available npm versions (stable/latest).